A solo developer building a recipe-sharing web app wants an AI coding agent to work on it over many sessions, and she would like written house rules to start from instead of a blank page. Anthropic's GitHub repository anthropics/cwc-long-running-agents has an example at `claude-code-config/.claude/CLAUDE.md`. Titled "Long-running conventions for this project" and licensed Apache-2.0 (Copyright 2026 Anthropic PBC), it sets conventions for a long-running Claude Code agent: a progress-file handoff between sessions, one feature at a time, and proof before passing. The README beside it describes the `.claude/` folder as a starting point to copy and adapt. From inside `claude-code-config/`, she runs:

```bash
cp -r .claude/ /path/to/your/project/
chmod +x /path/to/your/project/.claude/hooks/*.sh
cd /path/to/your/project && claude
```

The hooks in that folder require `bash`, `git` and `python3`; without `python3` they silently do nothing.